**Each request is checked for the beta on its own**

Sending a beta on turn one doesn't cover turn five. In a Claude API conversation where a refused request was retried on another model through server-side fallback, the history you send back can contain a `fallback` block. The API accepts that block only from a request that itself has the beta, and otherwise answers with a 400 error. A practical setup is to attach the `server-side-fallback` beta, for example `server-side-fallback-2026-07-01`, wherever the conversation's requests are built, so no turn goes out without it.